**Sorting failures for an on-call runbook**

An internet provider's help chat continues paused answers on Claude API message threads, using the token from Resumable Messages (beta, header `resumption-2026-10-08`). The engineer writing the on-call runbook wants to know where each failed continue request leads.

The failure type decides. An `error_code` starting with `thread_` is handled by the thread error table for message threads. A `resumption_` code, a 429 error, or a 5xx error is handled by Resumable Messages troubleshooting.

The `thread_` branch needs one extra entry. If the recovery yields a newer response, that response counts as the next one in the turn and is processed as such. Should it have paused, its token is the one to use from then on, in place of the earlier token.